**`ant apply` left a `claude-lock.json` in my repo. Commit it or ignore it?**

Commit it. `claude-lock.json` is the lockfile that the ant CLI's `ant apply` command writes. Anthropic's changelog entry of September 3, 2026, which introduced `ant apply` in version 1.30.0 of the CLI, says to commit the lockfile so that later runs update the same resources instead of creating new ones. That applies to runs on your own machine and to runs in CI (continuous integration). The resources in question are the ones you describe in files in your repository: agents, environments, skills, memory stores, and deployments.